**Which step was Claude on?**

Mei is a platform engineer at an insurance company. Windows logs have confirmed that Excel hung at 10:42 on an actuary's PC during a Claude for M365 session, in which Claude works inside the Office app. She now wants Claude's side of the story, including any step that failed.

Her company has configured a custom OpenTelemetry collector for Claude for M365. A collector can hold traces, which are records of what Claude did in each turn, including steps that failed.

Mei searches the collector for traces at the time of the problem, 10:42, which the actuary gave in her report. The collector is the last record in a crash or hang investigation. It follows the user's report and transcript, the Windows records, and the Office Telemetry Log.